A team lead wants everyone to try Claude Code, but hears objections. A designer who edits stylesheets avoids the command line, a backend developer won't leave his editor, and the release engineer asks whether it can be part of automated builds.

Claude Code is not limited to the terminal. An interface is the place where someone sends Claude prompts and sees its work, and Claude Code can be accessed through six: the terminal, the desktop app, IDE extensions, claude.ai/code, Remote Control, and CI/CD pipelines. The designer can pick the desktop app or claude.ai/code, the backend developer can use an IDE extension, and the release engineer can reach Claude Code through CI/CD pipelines. Remote Control serves anyone who wants a browser while code keeps running on their own machine.